Archiving a vault can halt an agent's recurring work on a self-hosted Claude Managed Agents server. If a schedule uses that vault, or anything else that turns out to be archived or missing, the server refuses the run and puts the schedule on pause. To learn what went wrong, authenticate with the server API key, list the runs that have errors, and use each error to fix the scheduled deployment.